Monday morning at a school-bus routing company starts with a ritual: the developer logs in to each server and checks by hand whether the processes serving the route-planning agent are still picking up jobs.

A single call gives a view of the queue instead. In a Claude Managed Agents self-hosted environment, workers on your machines long-poll Anthropic's work queue, and `stats` reports on that queue. With the Python SDK:

```python
import anthropic

client = anthropic.Anthropic()
print(client.beta.environments.work.stats(environment_id))
```

The CLI equivalent is `ant beta:environments:work stats`. The result has type `work_queue_stats` and carries four fields: `depth`, `pending`, `oldest_queued_at` and `workers_polling`.

This is a control-plane call covered by the `managed-agents-2026-04-01` beta header, and it needs the API key rather than the environment key. He should run it from somewhere other than a worker host, where that organization-scoped key would be exposed to agent tool calls.